**Q: Can someone give me a curl command I can paste to archive a Claude API vault? I don't know what JSON to put in the body.**

You don't need any JSON. Archiving a vault (the object that stores credentials for agents during sessions) through the beta Archive a Vault endpoint is a POST with an empty body, which the command signals with `Content-Length: 0`. Set `VAULT_ID` to the vault's identifier and `ANTHROPIC_API_KEY` to your API key, then run:

```bash
curl https://api.anthropic.com/v1/vaults/$VAULT_ID/archive \
    -X POST \
    -H 'Content-Length: 0' \
    -H 'anthropic-version: 2026-10-21' \
    -H 'anthropic-beta: managed-agents-2026-04-01' \
    -H "Authorization: Bearer $ANTHROPIC_API_KEY"
```

The key travels as a bearer token in the `Authorization` header. This form targets `api.anthropic.com`; Claude Platform on AWS and Google Cloud use other hosts and authentication.